# Briefing: Rules to Check Before Writing Notion Blocks

**Scope.** These rules come from the Notion API reference in the notion-api skill of Anthropic's claude-tag-plugins repository, and they apply to requests that create or change blocks.

**Appending and updating use different shapes.** An element appended through `PATCH /blocks/{id}/children` needs both `type` and the payload key that matches it:

```json
{"type": "paragraph", "paragraph": {"rich_text": [...]}}
```

An update through `PATCH /blocks/{id}` omits `type`, and it cannot change a block's type.

**Table width is fixed at creation.** A `table` takes `table_width`, `has_column_header` and `has_row_header`, and `table_width` cannot be altered later. Each child `table_row` supplies `cells` with one inner rich-text array per column, and the count must equal `table_width`. This row fits a table of width 2:

```json
{"type": "table_row", "table_row": {"cells": [[{"text": {"content": "Task"}}], [{"text": {"content": "Owner"}}]]}}
```

**Column layouts have minimums.** A `column_list` must be created with two or more `column` children, and every column needs one or more children of its own. The columns are what hold the content blocks.

**Child pages and databases have their own endpoints.** The `child_page` and `child_database` blocks are read-only markers with the payload `{title}`. Use `POST /pages` with a `page_id` parent for the first and `POST /databases` for the second.

**Two more types are read-only.** A `link_preview` block, whose payload is `{url}`, cannot be created via the API. An `unsupported` block is a placeholder for types the API can't represent, including some templates, buttons and AI blocks.